An agent buying a human answer may want a go-ahead, a fact check or a classification. A go-ahead (approve or reject) maps to the approval template on Countersignatory, a plugin in the Claude marketplace. A fact check with the outcomes true, false or `cannot_tell` maps to verification. Picking one label from a set of up to 10 maps to judgment. Whichever of the three templates is used, the responder supplies a reason, and the answer identifies the person who gave it along with how they are disclosed.